**Create a Memory on Google Cloud (Anthropic managed) with curl**

Create a Memory is the beta Claude API endpoint that adds a text document at a path to a memory store. This curl command calls it on Google Cloud (Anthropic managed):

```bash
curl https://claude.googleapis.com/v1/projects/$ANTHROPIC_GOOGLE_CLOUD_PROJECT/locations/global/workspaces/$ANTHROPIC_GOOGLE_CLOUD_WORKSPACE_ID/invoke/v1/memory_stores/$MEMORY_STORE_ID/memories \
    -H 'Content-Type: application/json' \
    -H 'anthropic-version: 2026-10-21' \
    -H 'anthropic-beta: agent-memory-2026-07-22' \
    -H "Authorization: Bearer $(gcloud auth application-default print-access-token)" \
    -d '{
          "content": "content",
          "path": "/P"
        }'
```

The URL names the project, workspace and memory store, the gcloud CLI provides the access token, and the body creates a memory at `/P` whose text is `content`.